**First Argo CD sync of our Claude Enterprise MCP tunnel went through. We created the CA ourselves and stored it in `tunnel-ca`. I assume we're finished?**

One step remains for the **Your own CA** option, where you create the certificate authority (CA) and give it to the stack's setup component. After the first sync, set `setup.skip: true` in your values and sync again. Within the Application's `source` block, that is:

```yaml
helm:
  valuesObject:
    setup:
      skip: true
```

Keep your other values alongside it. Without that setting, later setup runs on Argo CD can give running pods a certificate that the tunnel doesn't trust. Continue with the rest of the deployment once the pods are Ready.